Three friendly customers agreed to try an unreleased museum audio-guide writer. Two connected their Claude organizations without trouble. The third, invited later by email, clicked the button leading back to the app and arrived with `access_denied` and the app's `state` value in the redirect.

The difference lies in the app's status in Claude Platform OAuth, whose linked billing feature is in beta. When an app isn't live and the person isn't on its **Test users** list, that return button produces `access_denied`, and no connection between the organization and the app's user profile is made.

The developer has two remedies: add the third curator as a test user, or publish the app. Afterwards the curator goes to approve again through a new pushed authorization request. The accompanying `error_description`, `the user declined the request`, doesn't mean that the curator refused.